**Timing guardrails in a scheduled task prompt**

Timing guardrails are instructions in the prompt of a Claude Code Desktop local scheduled task that tell Claude what to do if the run starts late. They are needed because Desktop starts a catch-up run for a missed time when the computer wakes, so a 9am task might run at 11pm after a day of sleep. When timing matters, write something like:

```
Only review today's commits. If it's after 5pm, skip the review and post a summary of what was missed.
```